A custom tool whose permission policy was configured outside Terraform can fall back to `always_allow` after an agent update that changed something else entirely, with no trace of the reset in the plan. Users who stay on release 0.1.0 of the Anthropic Terraform provider face this behavior; release 0.2.0 was the one that added `permission_policy` to custom tools.